**Q: I assume the SQL syntax guidance in a skill from data-context-extractor is written from scratch for each company. Is that how it works?**

No, it comes from an existing file. The data-context-extractor skill, in the data plugin of Anthropic's anthropics/knowledge-work-plugins repository, generates company-specific data analysis skills from a template. That template's SQL Dialect section is filled by inserting the appropriate dialect section from the file sql-dialects.md. The heading carries the company's warehouse type, and the body is a single insertion instruction:

```markdown
## SQL Dialect: [WAREHOUSE_TYPE]

[INSERT APPROPRIATE DIALECT SECTION FROM sql-dialects.md]
```

SQL Dialect comes first among the template's sections, ahead of Entity Disambiguation.